**Q: What happens to a product review or web page text before the commerce-agents reference agent sees it?**

It gets fenced. In anthropics/commerce-agents, every tool result from catalog, review, policy, order, metric, message or web content passes through `Fence.fence_payload` in `commerce_common/fencing.py`, and the executor's `_fenced` applies this to every handler. The function does five things to the text:

- NFKC-normalizes it
- removes invisible and control characters
- replaces fence markers, forged turn markers and special tokens
- wraps it in the label of the role (shopping or merchant)
- cuts it at `max_fenced_chars`

A review containing a forged turn marker, for instance, arrives with that marker replaced and the content inside the role's label.